`config.type: "self_hosted"` in Claude Managed Agents puts tool execution in your container, and four safeguards are then impossible for Anthropic to provide. Anthropic cannot fast-revoke an environment key (the worker's credential for its work queue) after a leak. Verification of your image or supply chain is outside its ability too. It has no means of sandboxing tool execution within your container. Finally, once tool output has arrived on your infrastructure, Anthropic cannot enforce how long that output is kept.